**Unusable AWS, Google Cloud or Azure credentials in a TypeScript Agent SDK session**

Claude Code may fail to get working credentials for AWS, Google Cloud or Azure on the machine where it is running. The TypeScript Agent SDK has a dedicated error value for that case, available from SDK v0.3.267, which ships with Claude Code v2.1.267. For Azure credentials, Claude Code must be v2.1.317 or newer before the value applies. Check the `error` field of the `SDKAssistantMessage` for the `SDKAssistantMessageError` string `'cloud_credential_error'`.

```typescript
if (message.type === "assistant") {
  const badCredentials = message.error === "cloud_credential_error";
}
```